`fallback-credit-2026-07-01` is the beta header for fallback credit, the Claude Platform feature that lets a refused request be retried on another model without caching the conversation at full cost twice. The header has to be present on the request that ends up refused, since a refusal includes a credit token only when its own request had the beta. The practical rule is to send it on every request that might be refused.